**Q: Two weeks into my job and I've been told to "pull the spec document" for whichever Claude model we call. I don't even know what Anthropic names that thing. Where do I start?**

Anthropic calls that document a system card, or a model card in the case of Claude 2 and Claude 3. Either one is the detailed documentation of a Claude model or a group of models. Start at the "Model cards" page of the Claude Platform docs: https://platform.claude.com/docs/en/resources/overview. Scan the titles for your model's name and version, then follow the link. If your app calls Claude Sonnet 4.6, for example, the entry you want is titled "Claude Sonnet 4.6 System Card". Some titles name two models or a whole generation, so your model may share its card.